**Which SDK version has the Workflow tool, and how do I stop it needing approval?**

The `Workflow` tool ships in the TypeScript Claude Agent SDK v0.3.149 and later. It runs dynamic workflows, where the orchestration of many agents lives in a script that the runtime executes outside the conversation context. To auto-approve workflow runs, put `Workflow` in `allowedTools`:

```typescript
import { query } from "@anthropic-ai/claude-agent-sdk";

for await (const message of query({
  prompt: "Audit every service in this repo for unhandled promise rejections",
  options: {
    allowedTools: ["Read", "Grep", "Glob", "Workflow"],
  },
})) {
  if ("result" in message) console.log(message.result);
}
```

The tool's input and output schemas are listed in the Agent SDK's TypeScript reference. If your TypeScript SDK is older than v0.3.149, upgrade first.